# Dialogue: separating Anthropic's actions from users' actions in the Compliance API Activity Feed

**Junior engineer:** I want a view of the Compliance API Activity Feed that shows only what Anthropic did. Can I select on `actor.type`?

**Senior engineer:** Partly. Two values point to Anthropic. `anthropic_actor` means Anthropic acted on our organization, for example through internal tooling. `system_actor` means automated background processing by Anthropic systems, with no user or customer credential involved.

**Junior:** Will I see who or what it was?

**Senior:** For `anthropic_actor`, `email_address` is `null` every time, since Anthropic operators aren't represented by individual email. For `system_actor`, `service` gives the process name when it's known and is `null` when it isn't.

**Junior:** And everything labeled `user_actor` is a person.

**Senior:** No. It appears when a signed-in claude.ai or Claude Console user acts, and it carries `email_address`, `user_id`, `ip_address`, and `user_agent`. A process Anthropic runs on that user's behalf can also be filed under `user_actor` rather than `system_actor`.

**Junior:** Some `platform_memory_updated` rows have `ip_address` set to `0.0.0.0`. Could that be the signal?

**Senior:** It isn't one. On that type, and on `platform_memory_store_created`, `platform_memory_created`, and `platform_memory_deleted`, the value means no client address was recorded. Either the user or Anthropic could be behind it.

**Junior:** Then at least I'll catch Anthropic changing a setting's default?

**Senior:** The feed records nothing for that. Activities like `claude_organization_settings_updated` appear when someone saves a change to a setting. To learn a setting's present value, call the Get effective organization settings endpoint.